**Summaries in `thinking` blocks aren't the model's own words**

The summaries that Claude Opus 5.6 places in `thinking` blocks, once the `display` field of `thinking` asks for them, differ from what the model originally wrote. Their only proper use is display. To show them, walk through the Messages API response in order and render each `text` block and each `thinking` block that has content. Prompting is a further option: you can ask the model for progress updates, the longer text it writes between tool calls.